People standing at their kitchen bins open a waste-sorting app, photograph a yogurt tub or a dead battery, and expect a one-word verdict immediately: recycle, compost, trash, or drop-off. The developer expects huge numbers of these tiny requests.

Claude Haiku 5.5 suits this job. Released October 7, 2026, it is built for high-volume, latency-sensitive work, meaning many requests where response time matters. Its intended tasks include classification, extraction, routing, and subagent tasks, and choosing one of four bins is classification. The model accepts text and images as input, so the photo and a typed note such as "still has a foil lid" are both valid inputs.

Output is text only. The app gets back a written label and must supply any bin icon itself. On the Claude API, the model ID to request is `claude-haiku-5-5`.